Two failures show up in a veterinary clinic's scheduling agent on the same morning. A reminder tool that the developer removed last week leaves no trace in the event stream, while a failed lab-results lookup does leave events. The developer's alert only caught the second.

In Claude Managed Agents with async tools (beta, header `managed-agents-2026-04-01`), where scripts make the agent's tool calls, these cases differ. If the agent or a script calls a tool that the session doesn't have, such as a removed one, the call doesn't run and has no event. The agent gets an error.

The lab lookup belongs to an MCP server that the API couldn't use. A call to one of its tools also fails, but it can have events. An alert built on call events will miss calls to missing tools, so drop references to removed tools from the prompt.